**`Artifacts need a claude.ai login` and other publish failures**

`Artifacts need a claude.ai login` is a terminal error in Claude Code, and it means you have to sign in. Two other signs point to a broader cause: Claude responds that it can't publish, or it writes a local HTML file and gives no link. Either one means that artifacts (live pages published to claude.ai) aren't enabled for your session. In that case, check the availability requirements, which include being on a Pro, Max, Ultra, Team, or Enterprise plan.